A product manager's planning assistant switched from Claude Opus 5.5 to Claude Opus 5.6. Now its briefs are shorter, it begins looking things up before outlining an approach, and it estimates very little time for work that her engineers will do by hand.

These match known behavior differences, and the remedy is a prompt review. Relative to Claude Opus 5.5, Claude Opus 5.6 is more concise in its writing, can read more during research tasks, and can begin calling tools ahead of stating a plan.

Its time estimates usually assume that the model itself performs the work. When people will do it, the prompt should state that, for example: "Our engineers will carry out these tasks, so estimate for them." The guide Prompting Claude Opus 5.6 covers steering these behaviors.